Once a show opens, a theatre's stage manager makes the lighting cue sheet read-only. A designer then asks Claude, through the production's planning app, to lengthen a fade. The write is refused by the operating system, yet the app swallows the failure and returns an empty result.

Claude's text editor tool (`str_replace_based_edit_tool`) runs in the app's own environment, so the app is the one that meets the refusal and should report it. Permission issues with creating, reading or modifying files go back to Claude as a `tool_result` flagged as an error:

```json
{
  "role": "user",
  "content": [
    {
      "type": "tool_result",
      "tool_use_id": "toolu_01A09q90qw90lq917835lq9",
      "content": "Error: Permission denied. Cannot write to file.",
      "is_error": true
    }
  ]
}
```

That text is an example message and fits a blocked write like this one. The `tool_use_id` repeats the `id` of the call that failed.